**Model switches under preserved thinking are platform independent**

Preserved thinking determines which earlier thinking blocks a Claude model can use, and its model-switch rules are identical on every platform, including the Claude API, Amazon Bedrock, and Microsoft Foundry. When a conversation has passed through several models, check each of them separately against the model you are moving to. Suppose a history holds thinking from Claude Opus 5.5 and Claude Fable 5.1, and the next request goes to Claude Sonnet 5.6. Sonnet 5.6 reads the Opus 5.5 blocks and can't read the Fable 5.1 blocks.